Because Claude Code keeps whatever is pasted in context until the session ends, a full build log pasted early is carried on every later message. Two practices conserve usage here. For something big, like a lockfile, a data dump or that build log, save it to disk and give Claude the file's path, written without the @ prefix that would inject the entire file. For an error log or stack trace that is worth pasting, keep only the 20 or 30 lines that bear on the problem.